**Q: I cloned anthropics/healthcare hoping to grab a ready-made agent config for the Managed Agents API. Are there templates in the `managed-agents/` folder I can start from?**

No. In Anthropic's anthropics/healthcare GitHub repository, known as Claude for Healthcare, the `managed-agents/` directory is only a placeholder. Its README reserves the folder for `agent.yaml` templates that target the Managed Agents API at `/v1/agents`, and then states plainly: "Nothing here yet." You won't find a template there to copy or adapt.

What the repository does offer is the healthcare plugin, a bundle of skills for payer, provider, pharma and general engineering work, with hosted MCP servers connected. You install it with:

```bash
/plugin marketplace add anthropics/healthcare
/plugin install healthcare@healthcare
```